# Choosing between `Raster` and `Svg` for a chart in a Claude Code mod

Two of the elements a Claude Code mod can draw pictures with are `Raster` and `Svg`. The choice depends on which app the user runs.

**Pick `Raster` for the terminal.** It is a grid of colored character cells that the terminal draws, and it fits a heat map, a sparkline, or a game board. It takes `key`, `columns`, `rows`, and `cells`. The `cells` prop is a packed string, which a helper in the mod's own code builds from rows of `[character, color]` pairs:

```javascript
const DEFAULT_COLOR = 0x01000000
function cellsOf(rows) {
  const numbers = rows.flat().flatMap(([char, color]) => [char.codePointAt(0), color, DEFAULT_COLOR])
  return new Uint8Array(Uint32Array.from(numbers).buffer).toBase64()
}

Raster({
  key: 'grid',
  columns: 3,
  rows: 1,
  cells: cellsOf([[['█', 0x2e7d32], ['█', 0xf9a825], ['█', 0xc62828]]]),
})
```

**Pick `Svg` for the Desktop app and the VS Code extension.** Those two apps draw the SVG document held in `source`:

```javascript
Svg({
  alt: 'Three bars of rising height',
  width: 120,
  height: 60,
  source:
    '<svg xmlns="http://www.w3.org/2000/svg" viewBox="0 0 120 60"><rect x="10" y="40" width="20" height="20" fill="#2e7d32"/><rect x="50" y="25" width="20" height="35" fill="#f9a825"/><rect x="90" y="5" width="20" height="55" fill="#c62828"/></svg>',
})
```

**Branch when users run both kinds of app.** An `Svg` has a gap in the terminal: a pane that returns that element alone opens empty. The mod avoids the blank pane by checking `e.surface` on the render event and returning another tree there. A bar chart could be an `Svg` in the Desktop app and the VS Code extension and a `Raster` in the terminal.